A firewall administrator at a manufacturing company has switched off every connection from Claude Desktop on third-party (3P) to Anthropic. He expects near-silent logs, yet he finds outbound requests to hosts that belong neither to Anthropic nor to the inference provider.

Turning off the Anthropic connections leaves some connections to other hosts in place. Two sources are worth checking first. The virtual machine of tasks checks for its own updates directly. The app also reaches certain hosts for Code sessions, the sessions in which Claude Code runs.

To identify the second group, he should consult the Locked down profile, Anthropic's complete configuration for turning the connections off, which names the hosts that the app reaches for Code sessions. If his fleet includes Windows devices, Windows Error Reporting and certificate checks on Windows are two further topics to review.